Before launch, a reviewer of a podcast-guest booking agent asks where the code prunes Claude's old reasoning and status notes from the history. There is no such code, and the team wonders whether it has to write some.

It doesn't. When thinking blocks are sent back to the Claude API, the model sets which ones stay in the context, and developers don't need to remove any themselves. Claude Opus 5.6, for instance, keeps thinking from all earlier turns by default, while Claude Haiku 4.5 keeps only the turn in progress.

If the default doesn't suit the agent, thinking block clearing changes it in either direction, toward keeping more or keeping less. Clearing covers progress updates too. One cost to note is that cached messages miss from a cleared block onward, while cached tools and system prompt are kept.